A property-management firm writes its own launcher that picks up jobs and starts a worker for each tenant conversation. Once tenant history is attached to sessions, the jobs begin to fail. The developer had expected them, at worst, to continue without the history.

The launcher is dropping the work item's `secret`, spelled `Secret` in C# and Go. On a self-hosted worker for Claude Managed Agents (beta), the tenant history is a memory store that the worker downloads into the sandbox and syncs back. While memory support is enabled on that worker, a work item arriving with no `secret` for a session with attached stores fails outright. There is no fallback to running without memory.

The remedy is in the launcher. Whenever custom code starts the worker, it has to forward the work item's secret to that worker.